**Sent `async_tools: null` to switch async tools off on my deployment, same way I'd clear a budget. Got a 400. Why?**

`null` isn't accepted for that field. On a scheduled deployment in Claude Managed Agents (beta), `async_tools` controls whether the sessions it starts run with async tools, and you state the setting explicitly. Use `{"type": "enabled"}` to turn them on when creating or updating the deployment, and `{"type": "disabled"}` to turn them off. A request that sends `null` gets a 400 error, even though `null` is how you remove a `budget`.

In Python:

```python
client.beta.deployments.update(
    deployment.id,
    async_tools={"type": "disabled"},
)
```

The field is named `asyncTools` in Java and PHP, and `AsyncTools` in C# and Go.